`computer_20250124` is the computer use tool of Claude Haiku 4.5. Declaring it in a request to Claude Haiku 5.5 returns a 400 error. Claude Haiku 5.5 supports computer use through a toolset instead:

```json
{ "type": "computer_toolset_20260801" }
```

Amazon Bedrock offers one more option. There, Claude Haiku 5.5 also accepts the `computer_20251124` tool when the request sends the `computer-use-2025-11-24` beta header.